**My pod has no Anthropic key. Where does the first credential come from with Workload Identity Federation for the Claude API?**

It comes from your own identity provider, which issues the workload a signed JWT (JSON Web Token). Workload Identity Federation later trades that JWT for an Anthropic access token. On most platforms you don't have to build anything to get it, because it is already available through a Kubernetes projected service-account token, the Google Cloud metadata server, the Azure Instance Metadata Service (IMDS), or the GitHub Actions OIDC endpoint. For a pod, the projected service-account token is the usual route.

Two parts of the JWT tell Anthropic who is asking. The `iss` claim names the provider that issued it, while `sub` and the remaining claims pin down which particular workload holds it.